**Q: Our admin locked down the Claude Code sandbox and my repo's allowed domains and write paths stopped working. What exactly gets dropped?**

On Claude Code v2.1.285 or later, when managed settings set `sandbox.enabled` to `true` and either `sandbox.network.allowManagedDomainsOnly` is `true` or `sandbox.allowUnsandboxedCommands` is `false`, these entries in the repository's `.claude/settings.json` and `.claude/settings.local.json` are among those ignored for sandboxed commands:

- List entries in `excludedCommands`, `ignoreViolations`, `allowedDomains`, `allowUnixSockets` and `allowMachLookup`
- Port values in `httpProxyPort` and `socksProxyPort`
- Write paths from `allowWrite`, `Edit` allow rules and `additionalDirectories`
- Hosts from `WebFetch` allow rules

You might get no notice. Ask your admin to move any entry you need into managed settings.